On paper, Marcus's services each have an owning team, but he suspects one veteran answers nearly every alert. The `oncall-setup` skill in Anthropic's oncall-kit examines both sides when it proposes the routing tree for `ONCALL.md`, which sets who gets contacted. In Phase 1 (Mine), Claude crosses CODEOWNERS or module ownership with who actually responded per failure class in the incident threads. Disagreements are flagged as questions for Phase 2 (Interview) and are not guessed at.

If one person handled most incidents across classes, Claude is to flag a bus-factor finding for the Interview, framed as team resilience and never as commentary on the person. The suggested wording is "routing currently depends heavily on one responder; do you want the tree to distribute this?" Claude is told not to route around it itself, which leaves the decision with Marcus's team.